**Q: I've been clicking around Project settings in my Claude project and can't find where the goal, the repo list, or token usage live. Can someone map it out?**

Three sections of **Project settings** cover those:

- **Environment** has **Repositories in every thread**, the repositories that new cloud threads clone, and **Cloud environment**, the environment new cloud threads run in.
- **Memory** has **Initial goal**, the project's one-line goal, along with the project's memory files.
- **Usage** shows token use by thread.

The goal is under Memory, not General. A cloud thread is a cloud session that Claude starts for one task. You reach these settings at claude.ai/code or in the desktop app. Projects are in public beta on Pro, Max, Ultra, Team, and Enterprise plans.